**My schema has a dozen variables and I'd hate to tally rows by hand. Does the clinical-note-extract skill summarize how much of it got filled in?**

It does, in a completeness line placed below the review table. The clinical-note-extract skill in Anthropic's anthropics/healthcare repository tells Claude to count the fields requested, the fields populated and the fields that came back null, and to break the nulls down by reason. The skill's example of the form is "12 requested · 9 populated · 3 null (2 not mentioned, 1 redacted)". Read that as twelve schema variables, nine with values and three without, of which two were not mentioned in the note and one was redacted.